Tool call frames show an Inference hooks AI security server (Claude Enterprise only) the arguments of each call and nothing of its output. Output appears only if it is sent back to Claude, in which case a later prompt frame carries it, normally as a `tool_result` block. Two exceptions matter. In Claude Code and Cowork, a result arriving while Claude is busy with something else may show up in a `text` block of a `user` message. Some results are also swapped for a placeholder or omitted.